The `unit-economics` slash command belongs to the private-equity vertical plugin in Claude for Financial Services, Anthropic's GitHub repository `anthropics/financial-services`. Vertical plugins in that repository bundle skills, slash commands and data connectors by financial-services vertical. The command is defined in the file `plugins/vertical-plugins/private-equity/commands/unit-economics.md`, whose front matter gives it this description:

```yaml
description: Analyze unit economics (ARR cohorts, LTV/CAC, retention)
```

ARR stands for annual recurring revenue, and LTV/CAC compares customer lifetime value with customer acquisition cost.